Rashid builds a tool that answers inquiries for a wedding photographer, using Claude on Claude Platform. He put one perfect past exchange in the prompt as a model. The drafts now follow that exchange almost line for line, even when the inquiry is about something else.

The fix is more examples in the prompt. An example is a message Claude might need to answer paired with the reply wanted back, and Anthropic's prompting guide recommends using three to five of them. With only one, Claude might copy that example too closely.

Rashid asks the photographer for three more exchanges, bringing the total to four. All keep the same format and tone but cover different kinds of messages. He puts each in `<example>` tags and wraps the whole set in `<examples>` tags.